Ines, a market researcher, received several ZIP files from her Claude data export. She extracted them all into one folder called Archive, and now some content seems to have vanished.

The likely cause is overwriting. Files with the same name can replace each other when several ZIP files share a folder, so each one should be unzipped into its own folder. Multiple ZIP files are normal: some newer chats may arrive in a separate ZIP file, and a large export may split its list of artifacts across several.

Ines extracts each ZIP file again, one folder apiece. Some gaps may remain even then. In those newer chats, long tool results may be shortened and some details left out.